When Auto mode, where Claude decides which actions need approval, turns off on a user's device after an administrator edits the organization's rules, a malformed value is one possible cause. Claude Desktop on 3P (third-party mode) switches Auto mode off in that case, for example when the rules object has a member the app does not know, and keeps it off until the value is fixed. The managed-configuration key to check is `autoModeRules`, available since version 6.28899.2.